Every PDF that enters a freight broker's paperwork checker gets downloaded and encoded by the Java backend, including carrier rate sheets that sit at public web addresses and contracts already stored with Anthropic's Files API.

Encoding is only one of three options. In the Claude Java SDK, a document in a message is a `DocumentBlockParam`, and its content can be base64 PDF data, a PDF URL, or a Files API file ID:

```java
DocumentBlockParam scanned = DocumentBlockParam.builder()
    .source(Base64PdfSource.builder().data(base64String).build())
    .build();

DocumentBlockParam rateSheet = DocumentBlockParam.builder()
    .source(UrlPdfSource.builder().url("https://...").build())
    .build();

DocumentBlockParam contract = DocumentBlockParam.builder().fileSource(id).build();
```

Base64 suits files whose bytes the backend holds, the URL form suits the public rate sheets, and `.fileSource(id)` suits the stored contracts. Any of them is wrapped in `ContentBlockParam.ofDocument(...)` and passed to `.addUserMessageOfContentBlockParams(...)`.